A plant manager reads a bid comparison and sees that the quote he likes has a good price, an approved supplier and a workable lead time, yet is not marked as ready. He asks whether his nod would fix that. Under the supplier-quote-request skill of Claude for Manufacturing, a bid is "ready for buyer review" only when all four prerequisites hold: comparable cost, an approved supplier (or its requalification named), evidenced delivery, and accepted technical and quality terms. Otherwise it is "provisional", with what is open named, as in "Valley: provisional, change notification clause not stated". The buyer's approval is a fifth thing. It is recorded only when given and is never counted as a prerequisite for itself, so readiness is worked out from the four prerequisites, and the named open item is what needs attention.